Omar, a founder who doubles as his startup's administrator, needs to retire one leftover bot identity today and would rather paste a terminal command than write a program.

The Claude API's Archive Service Account endpoint takes a POST with an empty body:

```bash
curl https://api.anthropic.com/v1/organizations/service_accounts/$SERVICE_ACCOUNT_ID/archive \
    -X POST \
    -H 'Content-Length: 0' \
    -H 'anthropic-version: 2026-10-21' \
    -H "Authorization: Bearer $ANTHROPIC_API_KEY"
```

`SERVICE_ACCOUNT_ID` holds the ID of the service account, the named non-human identity to archive. `Content-Length: 0` signals that no body is sent.

Despite its name, `ANTHROPIC_API_KEY` must hold an OAuth access token with the `org:admin` scope here, obtained from `ant auth login --scope org:admin` or a workload identity federation rule. Admin API keys are not accepted. A 200 response contains the `ServiceAccount` object. The request is rejected with 400 if a live (non-archived) federation rule still targets the account.